**Always needed or sometimes needed: placing instructions in Claude Code**

The deciding question for an instruction in Claude Code is how often Claude needs it. Build commands, coding conventions, project structure, and "never do X" rules should always be known, so they go in the file that loads by itself every session, CLAUDE.md. That file cannot start a workflow. API docs and style guides are needed occasionally, and deploy, review, or release procedures are started by typing `/<name>`. Both of those belong in a skill, which loads on demand.